Marisol, a school principal, has two jobs for Claude this afternoon. She needs a staff memo whose content she has already settled, and she needs to work out how to handle a timetable clash she cannot yet see a way through. She would rather speak than type, but Claude offers two ways of speaking.

Her starting point decides it. Dictation, which turns speech into text in the message box, is for when she already knows what she wants to say or do, so it suits the memo. Voice mode, a spoken back-and-forth with Claude, is for figuring something out or practicing, so it suits the clash.

If she is still unsure, she can ask what she wants back. Text she can read and reuse points to dictation. A conversation points to voice mode.